Data and directions travel separately in a well-built tool loop on the Claude API. If a weather tool returns a temperature and a forecast, those values alone go back to Claude, with no added text about what to do next. The container for those values is the `tool_result` block, which should be kept to just the data. Developer instructions mixed into it risk being flagged by Claude as prompt injection.